**Pausing GKE automatic upgrades until Managed Agents sandboxes have moved**

Automatic upgrades on Google Kubernetes Engine (GKE) replace the Agent Sandbox `v1alpha1` API, so operators of self-hosted Claude Managed Agents pause them with a maintenance exclusion and complete the migration to `v1beta1` while it lasts. The cluster's version determines the type. A cluster on 1.37, or on a 1.36 patch older than 1.36.3-gke.1767000, takes `no_upgrades`, whose duration GKE caps. A cluster on 1.35, or on a 1.36 patch at 1.36.3-gke.1767000 or newer, takes `no_minor_upgrades`.